**Q: In RAG, does the question go to Claude first and the documents get fetched afterward to check the answer?**

The order is the reverse. Retrieval augmented generation (RAG) retrieves before it generates. When a query is sent, relevant information is first pulled from the knowledge base, using the input prompt to determine what's relevant. That information is then placed in the context window, the text the model can reference while writing, alongside the original query. The model uses it to guide the output.

As for who fetches: the model doesn't necessarily perform the retrieval itself. It can, however, if you set it up with tool use and a retrieval function. In either arrangement the retrieval happens at runtime.